To resume a Claude API response in which your client tool is waiting and an Anthropic-run server tool was deferred, answer only the client calls. In the Python SDK, filtering on `block.type == "tool_use"` skips `server_tool_use` blocks. The new request carries the prior `messages`, the assistant content, your results and the unchanged `tools`, and it goes through `client.messages.create`:

```python
output = "Linux demo-host 6.8.0-52-generic x86_64 GNU/Linux"  # replace with each tool's real output
tool_results = [
    {"type": "tool_result", "tool_use_id": block.id, "content": output}
    for block in response.content if block.type == "tool_use"
]
if response.stop_reason == "tool_use" and tool_results:
    continuation = client.messages.create(
        model="claude-opus-5-6", max_tokens=4096, tools=tools,
        messages=[*messages,
                  {"role": "assistant", "content": response.content},
                  {"role": "user", "content": tool_results}],
    )
```